`browser_state` has three placement rules in the Claude API. First, this tab-reporting content block may appear only on a result that answers a call to a member tool of the browser use tool (`browser_toolset_20260801`). Second, a single `tool_result` may contain it at most once. Third, it never goes on a result marked `is_error: true`. To express "no tab state to report," your application omits the block from the result.